A genealogy site's upload screen tells members they can submit "up to 750,000 words" of family letters for analysis in one go. That figure was set for an earlier Claude model. Now that the backend runs Claude Opus 4.7, a 700,000-word archive no longer fits, although the context window is 1M tokens.

The difference is the tokenizer, which converts text into tokens. The current Claude tokenizer was introduced with Claude Opus 4.7, and on it 1M tokens is roughly 555k words or 2.5M Unicode characters. Models before Claude Opus 4.7 fit about 750k words in 1M tokens. The same letters therefore take up more tokens than they did. The developer should base the upload limit on about 555k words or 2.5M characters, treating both as approximations, and split larger archives across requests.